A live preview of agent text in Claude Managed Agents arrives in two stages: an announcement of the message to come, then fragments of its text. The announcement gives the future event's type and ID and is named `event_start`:

```json
{"type": "event_start", "event": {"type": "agent.message", "id": "sevt_01abc..."}}
```

For `agent.message`, each fragment places its text under `delta.content.text` and is named `event_delta`:

```json
{"type": "event_delta", "event_id": "sevt_01abc...", "delta": {"type": "content_delta", "index": 0, "content": {"type": "text", "text": "Here is the summary"}}}
```